Translators at a subtitling studio use a terminology helper that searches online dictionaries. In one turn Claude, through the browser use tool (`browser_toolset_20260801`), sends `left_click` on `ref_3` (the search field), then `type`, then `key`. The click fails with a stale-reference error, the code stops, and only one result goes back. The Claude API rejects that follow-up request with `invalid_request_error`.

Stopping was fine, but staying silent was not. A member `tool_use` from an earlier turn that has no matching `tool_result` makes the request invalid, whether or not the call ran. The click gets its stale-reference error, and `type` and `key` each get this result under their own `tool_use_id`:

```json
{
  "type": "tool_result",
  "tool_use_id": "toolu_01FkP8rTz6uYh2mNq4LsXw7v",
  "toolset_name": "browser",
  "is_error": true,
  "content": "Not executed: an earlier action in this turn failed."
}
```

Three calls therefore produce three error results.